Preventing a manual edit and reverting it afterward are two different things. When Terraform manages Claude's settings for a Slack channel or workspace through the beta Claude Tag API (Claude Enterprise organizations only), reverting is what you get: most hand-made changes stand until the following apply and are then undone. A team that would rather have most of those edits stopped before they happen can use Claude Tag read-only mode.